**Bucket name already in use during EFS setup. What's the cleanup order?**

*Not sure it matters, but we have both CloudFormation and Terraform people.*

For Enterprise Frontier Safeguards (EFS, in beta) customer-owned storage on Amazon S3, a taken name means replacing the storage destination in the Claude Console.

- **CloudFormation:** delete the failed stack and the storage destination, then connect a new storage destination with another bucket name.
- **Terraform:** delete the storage destination, connect a new one with another bucket name, and apply using the commands that the **Connect storage** dialog gives for that new destination.

Check who holds the name first. If the bucket is in your own AWS account from an earlier Terraform apply, keep the name, and either restore the folder's state or run `terraform import`.